The zoom-oauth skill in the partner-built Zoom plugin (anthropics/knowledge-work-plugins) states that access tokens expire after 1 hour in all four Zoom OAuth flows. The flows differ in how they renew. Account (Server-to-Server, or S2S, with grant type `account_credentials`) and Client (chatbot, `client_credentials`) request a new token. User (`authorization_code`) and Device (`urn:ietf:params:oauth:grant-type:device_code`) use a refresh_token, which has a 90-day expiry.